**I'm computing "percent of controls implemented" as passed divided by total from Security posture results. Any flaw in that?**

Yes, the numerator can overcount. In claude.ai Security posture, `passed` covers more than controls that meet the recommended value. When an `accepted_risk` attestation is in effect on an automatic or manual control, the result is also `passed`. That attestation is a person's statement that the control is not in place and that the organization accepts the risk.

Suppose an admin attests Accepted risk on the manual control `oauth_conditional_access`. It counts as `passed` with nothing implemented, and your percentage rises. A `passed` result is therefore no proof of implementation. Label the metric as controls passed, or use the Compliance API's Security posture events, which show who accepted which risk, to account for accepted risks separately.